Section 8.3.4 of the anthropics/healthcare clinical trial protocol template from Anthropic closes its customizable example text with a recording window. A person entered at <Insert role or name> records all reportable events with start dates any time after informed consent is obtained, until 7 days (for non-serious adverse events) or 30 days (for serious adverse events) after the last day of study participation. At each study visit the investigator asks about such events since the last visit. Events are followed for outcome information until resolution or stabilization.